A policy researcher at a think tank likes her Python research agent's findings but reformats each report by hand, turning bare URLs into links and gathering them at the bottom.

A system prompt, the standing instruction given to the agent, fixes this in the Claude Agent SDK. It can encode research standards, preferred sources, citation format or output structure. Domains differ in what they require: financial analysis needs different rigor than tech news summaries. She sets it through `system_prompt`:

```python
from claude_agent_sdk import ClaudeAgentOptions

RESEARCH_SYSTEM_PROMPT = """You are a research agent specialized in AI.
When providing research findings:
- Always include source URLs as citations
- Format citations as markdown links: [Source Title](URL)
- Group sources in a "Sources:" section at the end of your response"""

options = ClaudeAgentOptions(
    model="claude-opus-5-5",
    system_prompt=RESEARCH_SYSTEM_PROMPT,
    allowed_tools=["WebSearch"],
    setting_sources=[],
)
```

She passes `options` to `ClaudeSDKClient`, and her individual questions no longer need to repeat the citation rules.